`keepalive_interval_ms` sets how often a Zoom RTMS (Real-Time Media Streams) bot sends a keep-alive ping in the partner-built Zoom plugin's RTMS bot guide, from Anthropic's knowledge-work-plugins repository. It defaults to 5 seconds, with a 3-second minimum that the code enforces through `Math.max`. Two related defaults accompany it: `keepalive_timeout_ms: 15000` expects a pong within 15 seconds, and `webhook_wait_timeout_ms: 300000` waits up to 5 minutes for the webhook.

```javascript
keepalive_interval_ms: 
    Math.max(parseInt(process.env.RTMS_KEEPALIVE_INTERVAL_MS) || 5000, 3000),
```